**What does an `approved` connector decision with `resolved_count` of `0` mean in the Activity Feed? Nobody was approved for anything.**

That combination is what removing a connector request block on its own produces. A block stops a connector from being requested, and the Compliance API's Activity Feed reports block changes through `admin_connector_request_resolved`, which never states that a block was set or removed. Setting a block is recorded with `decision` as `dismissed`. Removing one by itself is recorded as `approved` with `resolved_count` (the number of waiting members answered) at `0`.

For current blocks, call `GET /v1/organizations/connector_request_blocks` with `anthropic-beta: ce-connectors-2026-09-16`. That Connectors API is in beta for Claude Enterprise and unavailable with HIPAA readiness enabled.